**Q: If the whole point was matching RFC 9728, why did MCP's SEP-985 say servers SHOULD send WWW-Authenticate when the RFC only says MAY?**

That small deviation was intentional. Model Context Protocol (MCP) proposal SEP-985 (2025-07-16) picked SHOULD because the WWW-Authenticate response header makes other features easier to support, incremental authorization being the named one. Picture a client that requests a tool but lacks some of the scopes it needs. The server can answer with a WWW-Authenticate challenge indicating those scopes, so the client learns what else to obtain. SHOULD encourages servers to keep sending the header without making it mandatory. SEP-985 is Final and preserved as a historical record; the current MCP specification and changelog are the authority on today's requirements.